**What is Docfarm? I saw it in the Claude marketplace.**

Docfarm is a plugin listed in the Claude marketplace at claude.com/marketplace/plugins/docfarm. Its one-line description reads "Host, share, track and collaborate on anything you build with AI," and its slogan is "Create with Claude, share with Docfarm." The slogan describes the division of work: the content is made with Claude, and Docfarm handles hosting it, sending it to other people, following how they engage with it and working on it together. The listing page has an "Add to Claude" link.